Lumen, the code search plugin from Ory Corp, works in three steps according to its Claude marketplace listing. It first indexes a codebase using Go AST (abstract syntax tree) parsing. It then creates embeddings with either Ollama or LM Studio. Finally, it exposes vector search to Claude through an MCP server.